`IZoomVideoSDKCmdChannel` is the command channel class of the Zoom Video SDK for Linux. The Linux API reference in the Zoom plugin for Claude lists it in the Helpers table even though its name does not end in `Helper`. That table also includes `IZoomVideoSDKCRCHelper`, described as the CRC helper; `IZoomVideoSDKWhiteboardHelper`, for the whiteboard; `IZoomVideoSDKAnnotationHelper`, for annotations; and `IZoomVideoSDKNetworkConnectionHelper`, for the network connection.